Live-sports reminders keep arriving with kickoff times that mean nothing to a fan who has just landed in another city. The app detects the new location mid-chat and needs the agent, running on Claude Sonnet 5.5 in Claude Managed Agents, to treat it as standing background. With the Python SDK, a `system.message` event adds that context to the open session:

```python
client.beta.sessions.events.send(
    session.id,
    events=[
        {
            "type": "system.message",
            "content": [
                {"type": "text", "text": "The user's current timezone is America/New_York."},
            ],
        },
    ],
)
```

`content` is a list of text items and accepts between 1 and 1000 of them, so the fan's favorite teams could follow as further items. The text applies to this turn and all later ones. Claude Sonnet 5 does not support the event, and while the session is idle with `stop_reason: requires_action`, this standalone request is rejected until the pending tool events are resolved.